`ACTIONS_ID_TOKEN_REQUEST_URL` and `ACTIONS_ID_TOKEN_REQUEST_TOKEN` are environment variables that the GitHub Actions runner exposes inside a job with the `id-token: write` permission. For Workload Identity Federation with the Claude API, the job calls the URL with the request token as a bearer credential and the chosen audience as a query parameter. It then saves the returned JSON Web Token (JWT) to a file:

```yaml
- name: Fetch GitHub OIDC token
  run: |
    curl -sS -H "Authorization: Bearer $ACTIONS_ID_TOKEN_REQUEST_TOKEN" \
      "$ACTIONS_ID_TOKEN_REQUEST_URL&audience=https://api.anthropic.com" \
      | jq -r .value > /tmp/gha-jwt
```